**Rust dev here, with some ops scripts on the CLI. What's the syntax for dropping a deployment's budget, and is it a one-way door?**

For a Claude Managed Agents scheduled deployment (beta), send `"budget": null`. In Rust that is `.budget(Nullable::Null)`, and on the CLI it is `--budget null`. The other SDKs write it like this:

| SDK | Syntax |
|---|---|
| Python | `budget=None` |
| TypeScript | `budget: null` |
| Ruby | `budget: nil` |
| Go | `Budget: param.NullStruct[anthropic.BetaManagedAgentsBudgetLimitParam]()` |
| Java | `.budget(Optional.empty())` |
| C# | `Budget = null` |
| PHP | `requestOptions: ['extraBodyParams' => ['budget' => null]]` |

It is reversible. A deployment can be given a budget again after you remove one, which is where it differs from a session.